House Blueprints for Minecraft, a plugin in the Claude marketplace, delivers a build plan in four parts, according to its listing. The plan has a picture, the list of blocks, and every layer of the structure from the ground up. It also comes with a schematic file for Litematica or WorldEdit. A user gets the plan by telling Claude what they want to build in Minecraft.